Prompt checks in Inference hooks (Claude Enterprise) work from prompt frames, the requests sent to the organization's AI security server. For an attachment, a prompt frame can hold metadata and extracted text, but never raw file or image bytes. Image-only content, such as a screenshot of a document, therefore isn't inspected by prompt checks. The transcript might also contain only the parts of a document that Claude reads as text.